`ant apply` belongs to the `ant` CLI and sits at the center of Anthropic's recommended setup for Claude Managed Agents. Agents and environments are defined in files under version control, and the command syncs those files. The CLI thereby owns the control plane, meaning create and update operations. Application code, such as a Go service built on the Anthropic Go SDK, owns the data plane: it starts sessions using the stored agent ID.